The Account and Billing categories of Zoom's classic OAuth scopes meet at two APIs. Comparing the list for `billing:master` with the list for `account:master` in `classic-scopes.md`, the scope reference of the Zoom plugin in the anthropics/knowledge-work-plugins GitHub repository, shows that both scopes include the API named "List upcoming renewal accounts" and the API named "Get plan usage".